`CallToolResult` with `isError: true` is the form that the Model Context Protocol (MCP) 2026-07-28 examples give to invalid tool input and to missing required arguments in a `tools/call` request. A text block in `content` explains the problem, and `resultType` stays `"complete"` even though the call ended in an error. This result reports a missing argument to the `calculate` tool:

```json
{
  "resultType": "complete",
  "content": [
    {
      "type": "text",
      "text": "Invalid arguments for tool calculate: Missing required property 'expression'"
    }
  ],
  "isError": true
}
```